**Paycor WISE Assistant: natural-language use in Claude**

Paycor WISE Assistant, a plugin in the Claude marketplace, is used through natural language. Users can put questions about their workforce to it, look for answers about HR functions, and receive guidance on administrative tasks, limited to the tasks that are supported. All three activities take place inside Claude, so the user does not have to leave Claude or switch between applications.